Amara automates agent deployments for a nonprofit. Her API key isn't tied to any single workspace, and she needs new agents to land in the one her volunteers use.

In the Anthropic Terraform provider, `workspace_id` is the `wrkspc_...` ID of the workspace to manage. An API key that isn't scoped to a workspace acts in the workspace given there, which settles Amara's problem:

```terraform
provider "anthropic" {
  organization_id = "00000000-0000-0000-0000-000000000000"
  workspace_id    = "wrkspc_00000000000000000000000"
}
```

The argument doubles as a safeguard, because the provider stops if the credentials are for another workspace. If someone later supplies a key scoped to a different workspace, the run halts. For any other organization-level credential, meaning one other than such an unscoped API key, `workspace_id` should be omitted.